**When Claude's words and the quote disagree**

A customer reads an answer that allows 30 days to return an opened blender, yet the quote beside it says 15 days. The policy really says 15, and Claude's sentence is the mistaken one. The quote can be trusted as the policy's text because the Claude API lifts it directly from the document the app sent, whereas the surrounding sentence is Claude's own and may misstate the policy. The copied passage that makes this check possible is the citation's `cited_text` field.